**All tools from an SDK MCP server are missing, with no schema warning**

If no tool at all from a server built with `createSdkMcpServer()` reaches Claude, and no schema warning explains it, check the installed version of the TypeScript Claude Agent SDK. Older releases let one input schema that couldn't be converted to JSON Schema break the entire tool listing of that MCP (Model Context Protocol) server, and they gave no schema warning. That behavior applied to versions earlier than v0.3.286.